Most of the capability that extra effort can add to Claude Fable 5.2 has already arrived one step above `medium`. Past that point, the returns vary from task to task and are not consistent. That step is the `high` level of effort, the control over the model's thinking, tool calls, turn time, and token use. The Claude API applies `high` to Claude Fable 5.2 by default, so a new integration can begin there. A use case might justify going lower or higher, and your own evals should decide that.